How much should each role cost, and how many people does the job need? Henrik, a finance manager at a facilities maintenance company, has to answer both for a government bid, and he wants evidence for a price that could win.

The GovTribe plugin for Claude includes a skill for this, govtribe-pricing-data. It is for GovCon (government contracting) labor rates, line items, staffing, pricing models or price-to-win evidence. Henrik's cost per role is a labor rate question, his headcount is a staffing question, and the support that he wants for a winning figure is price-to-win evidence.

He should keep the skill to pricing tasks. Its description states, "Do not use for broad market research or proposal drafting." Market sizing and forecasts have their own skill in the plugin, govtribe-market-intelligence, and draft responses come under govtribe-proposal-workflows.